**Q: Is the SDK's JWT all my Zoom bot needs to get into any meeting?**

No. The Zoom plugin's meeting-bots guide ties the required tokens to whose meeting it is and, for external meetings, to the date. The JWT that authenticates the Meeting SDK is needed in every case:

- Your own meetings need JWT + ZAK.
- External meetings before Feb 2026 need JWT only.
- External meetings after Feb 2026 need JWT + OBF.

The second token is set on the join parameters:

```cpp
// For own meetings: Use ZAK token
param.userZAK = zakToken;

// For external meetings (after Feb 2026): Use OBF token
param.onBehalfToken = obfToken;
```

The zoom-rest-api skill covers retrieving both tokens.